Speechwriters using a drafting tool hover over a claim to see the supporting line from a briefing memo, with the memo's name above it. The developer needs to know which response fields can fill that tooltip and drive a highlight.

When a memo goes to the Claude API as a plain text document with the citations feature enabled, each citation has this form:

```json
{
  "type": "char_location",
  "cited_text": "The exact text being cited",
  "document_index": 0,
  "document_title": "Document Title",
  "start_char_index": 0,
  "end_char_index": 50
}
```

The tooltip takes its heading from `document_title` and its body from `cited_text`, which doesn't count toward output tokens. The `document_index` field identifies the memo among the request's document blocks, counting from 0. For the highlight, `start_char_index` is 0-indexed and `end_char_index` is exclusive, so 0 and 50 span characters 0 through 49.